**How to roll out async tools on a Claude Managed Agents scheduled deployment**

A scheduled deployment creates a session for each of its runs. Async tools allow the agent in such a session to keep working while tool calls are in progress. These steps enable them for a deployment.

1. **Upgrade first.** Move to the newest SDK or `ant` CLI, because earlier versions lack the `async_tools` field. If your calls are served by `EnvironmentWorker` or by the session tool runner, update that component before the feature goes on.

2. **Prepare the client.** The way tool calls must be answered is different under async tools. An existing client needs to be updated for that before its deployment is switched. Allow for possible added runtime and token cost as well.

3. **Review the models.** Support is verified for the agent's model after overrides and for the model of each predefined agent on the agent's list, whether or not a session ever starts it. The advisor's model is skipped.

4. **Set the field.** A deployment accepts `async_tools` when it is created and when it is updated. The value that turns the feature on is `{"type": "enabled"}`. The model check runs at this moment.

5. **Wait for the next run.** Each run's session takes a copy of the deployment's setting, so an update takes effect starting with the following run.

6. **Expect the check again later.** Changing the deployment's agent while async tools are on triggers the same model check, so verify the new agent's models before making the swap.